Spec sheets reach an electronics distributor's parts assistant by different routes. A customer may attach one in chat, a manufacturer may host one on its website, and the best sellers come up all day long. Each answer needs a page reference, and the developer wonders whether everything must first be fetched and stored the same way.

It doesn't. The Claude API citations feature accepts a PDF in three ways, chosen by the `source` of the `document` block:

```json
{ "type": "base64", "media_type": "application/pdf", "data": "<base64-encoded PDF>" }
{ "type": "url", "url": "https://example.com/datasheet.pdf" }
{ "type": "file", "file_id": "<id returned by the Files API upload>" }
```

Base64 data suits the attachment, a URL suits the hosted sheet, and a Files API `file_id` suits sheets that were already uploaded. In all three cases the block also carries `"citations": {"enabled": true}`, and the PDF needs extractable text to be cited.